**How to find the thread behind a failed workflow run**

When a dynamic workflow run in Claude Managed Agents (beta) ends with `result.error.type` `program_error`, the cause may lie in the workflow or in something the session depends on. The type is used when the workflow's code failed, when it broke a workflow rule that is not a limit, and when it let a failure on one of its threads, or in creating one, end the run. A model, MCP server or credential failure surfaces as `session.error` on the failing thread's stream. That alone doesn't end a run, but a thread it brings down can.

1. **Map threads to runs from the primary stream.** Lifecycle events of run threads (`session.thread_created` and `session.thread_status_*`) are cross-posted there. Message events are not. `session.thread_created` includes `workflow_run_id` for a run's thread and `null` for any other, and thread objects follow the same rule.

```python
run_threads = {}  # workflow_run_id -> creation events

def on_primary_event(event):
    if event["type"] == "session.thread_created":
        run_id = event["workflow_run_id"]
        if run_id is not None:
            run_threads.setdefault(run_id, []).append(event)
```

2. **Attribute status events correctly.** Because run threads' statuses mix with the primary thread's own, compare `session_thread_id` before updating any state. Thread webhooks are sent for run threads as for any child thread.

3. **Read each thread of the failed run.** Look up the `workflow_run_id` from `workflow_run.status_ended`, then search those threads' events for `session.error`.

4. **Interpret what you find.** A `session.error` points to a dependency that may have failed the thread. The `program_error` value by itself cannot separate that case from a bug in the workflow's code.